A user of Claude for Android might share sleep data while withholding body measurements, because health access is granted by data type on its own permissions screen. Changing that selection later does not happen alongside the location or calendar permissions. The path is Settings > Apps > Health Connect > App permissions > Claude, and it is available whenever the user wants it. This applies to the Health Connect beta, offered to US users on Android 14 or later with a Pro, Max, or Ultra plan.